Some tool calls in Claude Code are best decided by the person at the keyboard rather than by a script. A hook that runs before the call can hand the choice over, so that the user sees the normal permission prompt. It does this by exiting 0 and printing JSON:

```json
{"hookSpecificOutput": {"hookEventName": "PreToolUse", "permissionDecision": "ask"}}
```

The value that produces this escalation from a `PreToolUse` hook is `"ask"`.